**We only have one Claude organization across our whole Slack Enterprise Grid, yet a teammate from another workspace gets "Claude can't work with you in this conversation" in a shared channel. How do I let him in?**

When no other Claude organization is paired to a workspace in your Grid, Claude Tag gives you two ways to fix this. You can add him to a workspace that is already paired to your Claude organization, or you can pair his workspace to your organization. If it worked, his next mention of Claude won't get the notice. These options apply only while yours is the sole Claude organization paired in the Grid; with another one paired, he also has to use a channel belonging to your paired workspace alone.